A small company runs a searchable archive of court filings for law firms, and its founder wonders whether lawyers who work with Claude could reach that archive directly. Anthropic's GitHub repository anthropics/claude-for-legal has an open invitation for this. Claude for Legal is a set of reference agents, skills and data connectors for legal workflows, and its CONNECTORS.md file asks outside providers to contribute an MCP connector, meaning a server that exposes their system to Claude as tools.

The invitation covers anyone who builds or operates a legal data source, a research tool, a CLM (contract lifecycle management system), a DMS (document management system), an eDiscovery platform or a practice management system. The stated reason is that "the plugins are at their best when connected to authoritative sources." The founder's archive counts as a legal data source, so the next step is the file's submission process.